**Tunnel domain, route name, server path: the parts of a connector URL**

The tunnel domain is the middle part of the URL that a custom connector in claude.ai uses for an MCP server behind a Claude Enterprise MCP tunnel. It is shown on the tunnel's page. The route name goes in front of it and the server's path follows it:

```
https://docs.abc123.tunnel.anthropic.com/mcp
```

Here the route name is `docs`, the tunnel domain is `abc123.tunnel.anthropic.com`, and the path is `/mcp`. Every MCP server on the tunnel needs one custom connector of its own.